A team at an accounting firm is building a tool that drafts valuation spreadsheets. Their prototype runs a hand-written loop: generate a workbook, ask a second prompt to critique it, feed the critique back, repeat. They want to retire that loop, and they wonder whether choosing a particular model would give them a non-beta version of the platform's own mechanism.

That mechanism is outcomes in Claude Managed Agents. An outcome describes the end result and supplies a rubric, a markdown document of criteria. A grader, running in its own context window, checks the work against the rubric and hands feedback to the agent for the next iteration.

Model choice does not change the status: outcomes are in beta on every model. A session on `claude-opus-5-6` and a session on `claude-haiku-5-5` both use outcomes as a beta feature, with the `managed-agents-2026-04-01` header.